**Claude Tag and Claude Code cloud environments**

Claude Tag covers the sessions that Claude starts from Slack. Those sessions run in the same cloud environments as other Claude Code cloud sessions, such as the ones started from the Desktop app, the Claude mobile app, or claude.ai/code. A cloud environment is the configuration a cloud session runs in: it can allow or deny network access, set environment variables, store network secrets, and run a setup script before Claude starts working.